Keiko, an operations lead, tries to total what meeting assistance consumes by adding up a single product label, and the figure looks too small. She is reading the legacy per-user token usage report for Claude Enterprise, `GET /v1/organizations/analytics/user_usage_report`, with a `read:analytics` key and `group_by[]=product`.

The value `claude_meetings` covers work that Claude Meetings runs for the organization rather than for a user account. Some of that work is reported under `claude_code` instead, including work from before the organization's reports began to show `claude_meetings`. Other Claude Meetings usage, such as Claude using a member's connectors in a meeting, is reported as that member's own usage and not under `claude_meetings`. This report also leaves out usage with no user account, so Keiko should call `GET /v1/organizations/analytics/usage_report` with `group_by[]=product` to see all usage by product. New integrations use `GET /v1/organizations/analytics/usage`.